**Q: Can I see what the client side thinks is going on with my MCP server?**

Usually, yes. Most Model Context Protocol clients expose logs and connection state through their developer tools. This client-side view is one of three debugging aids, alongside the MCP Inspector (an interactive testing UI and the recommended first stop) and the server's own logging.

Claude Desktop is one such client. It writes log files to `~/Library/Logs/Claude` on macOS, `%APPDATA%\Claude\logs` on Windows and `~/.config/Claude/logs` on Linux. To follow them on macOS:

```bash
tail -n 20 -F ~/Library/Logs/Claude/mcp*.log
```

For any other MCP client, check that client's documentation to learn where it shows logs and connection state.